**Q: Can I point one MCP client at my Git server, my database server and an API server?**

You can't. A Model Context Protocol (MCP) client communicates with exactly one server. The host application creates the clients, so a host using your three servers runs three clients, each paired 1:1 with its own server.

Within that pairing, the client carries protocol messages in both directions and takes care of subscriptions and notifications. It also maintains the security boundaries between servers. To add a fourth server, the host creates a fourth client for it rather than giving an existing client a second connection.